**What a successful target read proves about a Claude Tag Bundle**

In the Claude Tag API, available in beta to Claude Enterprise organizations only, a Bundle target records one Bundle attached to one Slack channel or workspace. This Python call reads one:

```python
client = anthropic.Anthropic()

target = client.beta.organization.claude_tag.bundles.targets.retrieve(
    "btgt_011CZkZpBv9yQd6wKhAr8MnU1CZkZwPd5fSj8tMxUr3ZcH",
    bundle_id="capp_011CZkZjLP1cWxj5EtMmdgbq",
)

print(target.type)
```

Success confirms that this one attachment exists. It doesn't show that the Bundle is editable. The same Bundle might also be attached to a project or an entire Enterprise Grid, and most such unsupported attachments produce no target. A write to its instructions, repositories, plugins, credentials, or domain entries would then return `400` `bundle_attachment_not_supported`. Deleting credentials is the single change that still works.

The supported attachments are channels, group direct messages, workspaces, and Slack defaults. A channel rule, which applies a Bundle to channels by name, leaves the API free to edit it too, although only an organization owner can delete that Bundle in claude.ai.

Two other kinds of Bundle refuse edits. Changing the contents of the on-call Bundle returns `400` `bundle_on_call`, and every request for a Bundle that Claude Tag manages for itself returns `404`.

A failed read needs careful interpretation as well. Restrictions on changes normally skip reads, but an organization that uses a customer-managed encryption key (CMEK) can receive a `403` without an `error_code` on any request, this one included. Such an organization can also see `403` when it only removes repositories or plugins, or deletes a credential or domain entry.